**Q: Does Anthropic's knowledge-work-plugins repo have anything about putting the Zoom SDK inside a desktop app?**

Yes. The partner-built Zoom plugin in the anthropics/knowledge-work-plugins GitHub repository, a Claude plugin for planning, building and debugging Zoom integrations, includes a use-case guide titled "SDK Wrappers and GUI Integration". Within the plugin, the file is `skills/general/use-cases/sdk-wrappers-gui.md`, so its full repository path starts with `partner-built/zoom-plugin/`. The guide is about building custom language wrappers and GUI applications with the Zoom Meeting SDK and the Zoom Video SDK. Its overview covers C# apps on Windows (WPF, WinForms, .NET), Qt and GTK desktop apps on Linux, and headless or server-side use on Linux.